**Which organizations can list their Plugins through the Claude API**

Three conditions decide whether an organization can retrieve its Plugins programmatically. It must be a Claude Enterprise organization, it must not be a Claude Platform (Claude Console) organization, and HIPAA readiness must not be enabled for it. A developer whose organization lives in Claude Console therefore cannot build on this feature. These limits apply to the whole Plugins API, and so to its List Plugins endpoint, `GET /v1/organizations/plugins`.